CLUE Triage, the alert-sorting component of Anthropic's CLUE security platform, enriches alerts that would otherwise arrive as isolated signals, such as a failed login attempt, an unusual API call or a configuration change. The enrichment adds context: who the user is, what they were working on, and whether the activity matches patterns from their team. Jackie Bow of Anthropic's Detection Platform Engineering team calls that internal context "the missing piece" that helps alerts be contextualized for an environment.